A kitchen-renovation planner uses a hosted Claude agent that retains cabinet measurements and paint choices from one week to the next. The company uses its own encryption key on Claude Platform. Having heard that early-stage features might fall outside that key, the developer has begun sketching a private database to hold the agent's notes instead.

That workaround isn't needed for key coverage. The agent's notes live in Claude Managed Agents (beta) memory stores (beta), and customer-managed encryption keys (CMEK) explicitly cover memory stores, their memories, and their memory versions. Dreams (research preview) are explicitly covered too.

The warning she heard concerns beta and research preview features that aren't listed in Claude Platform's CMEK coverage, which might not be covered. Memory stores and dreams are listed by name as encrypted with the customer's key.